Priya builds an admin panel that shows details of whatever an agent session has attached. Her first version assumes that every lookup describes a code repository, because that was the only sample she had tested with.

The Claude API's Get Session Resource endpoint (beta, Managed Agents) can answer with three different object types, so her parser needs three branches:

- `BetaManagedAgentsGitHubRepositoryResource`, for a GitHub repository
- `BetaManagedAgentsFileResource`, for a file
- `BetaManagedAgentsMemoryStoreResource`, for a memory store attached to an agent session

A request to `GET /v1/sessions/{session_id}/resources/{resource_id}` returns one of these objects. In the example response for a repository, the `type` field has the value `"github_repository"`. Priya keeps her repository view for that case and adds separate views for the file and memory store objects.